Cataloging a museum's donated photographs could keep an agent busy indefinitely. The developer already counts pauses from threshold compaction, the beta Messages API feature (header `compact-2026-01-12`) that summarizes older context at a token trigger and, with `pause_after_compaction`, stops afterward. What remains is turning that count into a stopping rule.

Cumulative usage is estimated by multiplying the count by the trigger value. With a 100,000-token trigger and a 3,000,000-token budget, the thirtieth compaction reaches the limit. The Python client then adds a user message requesting a clean finish:

```python
TRIGGER_THRESHOLD = 100_000
TOTAL_TOKEN_BUDGET = 3_000_000

if response.stop_reason == "compaction":
    n_compactions += 1
    messages.append({"role": "assistant", "content": response.content})

    if n_compactions * TRIGGER_THRESHOLD >= TOTAL_TOKEN_BUDGET:
        messages.append(
            {
                "role": "user",
                "content": "Please wrap up your current work and summarize the final state.",
            }
        )
```

The comparison is `>=`, so hitting the budget exactly also prompts the wrap-up. The next request carries that message to the model.